Viktor, an IT administrator at a property firm, added an internal maintenance connector to Claude by URL many months ago. The developers recently updated its MCP App to show the work-order site in an `<iframe>`. They told him that Claude would ask him to allow the site, but no request appears.

The connector's age may be the reason. For embedded sites, which are websites loaded inside an MCP App's view, a connector added many months ago may not count as custom. The fix is to remove the connector and add it again.

If Claude still doesn't ask, availability is another possible cause. Embedded sites for custom connectors are available to a limited set of organizations, and not in every conversation. Where they aren't available, Claude usually doesn't ask the user to allow the origins.